Every dependency in a chess-lesson recap app carries a minimum version, by team convention. Adding `httpx2` after the upgrade to the `anthropic` Python SDK 1.x, a developer reasons that a fork should inherit its parent's number and copies `>=0.27` from the old `httpx` entry.

That specifier is wrong for the new package. `httpx2` is the maintained fork of `httpx` on which 1.x depends, but it has its own version line, and that line starts at 2.0. A floor carried over from `httpx` refers to the other package's numbering. The entry should read:

```
httpx2>=2.0
```

The alternative is to match whichever version `anthropic` resolved in the project. To see the available releases, the developer can run:

```
pip index versions httpx2
```

The entry is needed here because the app's modules import `httpx2` directly; otherwise it simply arrives with `anthropic`.